Five LSEG tools feed one macro and rates dashboard: `qa_macroeconomic` for macro indicators, `interest_rate_curve` for the yield curve, `inflation_curve` for real rate decomposition, `ir_swap` for swap spreads, and `tscc_historical_pricing_summaries` for historical yield context. An opening step that gathers the user's input and a closing step that synthesizes the dashboard bring the total to seven steps. That sequence is the workflow of `/macro-rates`, a command in the LSEG Financial Analytics Plugin.